**Vision, PDF input, and extended thinking across providers**

Vision, PDF input, and extended thinking are capabilities of Claude models rather than features of Claude Code. As a result, they work on every provider that offers the model in question. A Claude Code user on Amazon Bedrock, Microsoft Foundry, or the Anthropic Console needs to check whether the provider offers the model, since the capabilities come along with it.